Federal, state and private foundation grants can all be searched using natural language through one plugin in the Claude marketplace, by that plugin's own account. The listing puts the coverage at virtually every grant opportunity that exists, and the word "virtually" qualifies the claim. This search belongs to Granted, a grant discovery plugin that can be added to Claude.